**`plugins.versions.create` and `plugins.versions.list` in the Anthropic TypeScript SDK**

`client.beta.organization.plugins.versions.create(pluginID, { ...params })` is a beta method that creates a version of an organization plugin. It sends POST /v1/organizations/plugins/{plugin_id}/versions and returns a `BetaPluginVersion`. `client.beta.organization.plugins.versions.list(pluginID, { ...params })`, also beta, sends GET to the same path and returns the plugin's versions as a `BetaPluginVersionsPageCursor`. The plugin ID is the positional argument of both.

```ts
// POST -> BetaPluginVersion
await client.beta.organization.plugins.versions.create(pluginID, { ...params });

// GET -> BetaPluginVersionsPageCursor
await client.beta.organization.plugins.versions.list(pluginID, { ...params });
```